Where an agent runs determines how it gets on-demand guidance from a frontier model. Someone working in Claude Code uses the advisor tool there to escalate hard decisions. A team on Claude Managed Agents gives the session an advisor. An application that sends its own requests to the Claude API includes the advisor tool, a beta feature, in the request. All three are routes to the same design, the advisor strategy.